**When a Claude Code cloud session can't start in your own environment**

Members of a Team or Enterprise organization lose the ability to start Claude Code cloud sessions in their personal environments when an Owner turns those off. The remedy is to move new sessions, scheduled tasks, and projects to a shared or self-hosted environment, and CLI users pick it by running `/remote-env` in the terminal. Two messages can signal this situation: "Your organization doesn't allow sessions in this environment" and "Environments are managed by your organization".